**Turn-scoped system messages and the silent agent**

An agent built on the Claude API can spend many consecutive steps calling tools without producing anything a person can read. From the user's side, the work looks stalled even when it is going well. A turn-scoped system message is one way to break the silence.

A turn-scoped system message is an entry in the `messages` array with the role `system` and a `clear_at` field. Its instruction applies until the next user message and then lapses:

```python
messages.append(
    {
        "role": "system",
        "content": (
            "The user hasn't heard from you in a while: "
            "say in a few words what you're doing, then continue."
        ),
        "clear_at": "next_user_message",
    }
)
```

That short lifetime suits a request for a status update, which matters at one moment and not for the rest of the conversation. The application counts the tool-calling steps that showed the user nothing, and it sends the message only once several such steps have passed in a row. The reminder therefore reaches Claude when a person has actually been left waiting.

Expiry of the instruction does not mean deletion of the message. The application leaves every reminder in `messages` on later requests. Because the history is only ever extended, the prompt cache continues to match, and thinking blocks that Claude produced after the reminder remain valid.

Anthropic measured the technique on Claude Opus 5.5. The share of coding tasks containing a long silent stretch fell by about half, with no measurable change in cost. The pattern is in beta, and Anthropic's Python example sends the betas `thinking-display-updates-2026-08-18` and `mid-conversation-system-clear-at-2026-08-21`.